**Can I save a response ID today and use it next week to see how my Claude prompt drifted?**

Cache diagnostics isn't suited to that. For each Messages API request that includes the `diagnostics` object, the API stores a fingerprint, a record of hashes and token-count estimates keyed by the response `id`. Passing that `id` as `previous_message_id` looks up the fingerprint, but fingerprints expire after a short period.

Once too much time has passed, no stored fingerprint exists for the ID, and the response reports `previous_message_not_found`. That result is not evidence that your request changed. Run comparisons between closely spaced requests, typically by carrying the latest response `id` forward on each turn of a conversation.